A terminal that displays no progress while Claude Code is downloading is behaving as expected, because the native install command does not report progress during the download. On macOS, on Linux, and in WSL, the same line installs the Claude Code CLI by fetching the `install.sh` script with `curl` and piping it to `bash`:

```bash
curl -fsSL https://claude.ai/install.sh | bash
```

This command is the native install, the recommended method for those three systems.